The Knowledge Graph Extraction Evaluation is part of the knowledge graph guide in Anthropic's claude-cookbooks repository. It scores two things, entity extraction and relation extraction, by comparing the extracted results with a hand-labeled gold set. That gold set is the file `capabilities/knowledge_graph/data/sample_triples.json`. For entities and for relations, the evaluation reports three numbers: precision (P), recall (R) and F1.